Three Claude workspaces serve a ski-resort booking site, and before the season opens its developer hopes to adjust all their traffic caps with one call.

The Rate Limits API, part of the Claude Admin API, changes caps in smaller units. A request to `POST /v1/organizations/workspaces/{workspace_id}/rate_limits/{rate_limit_id}` names exactly one workspace and one rate limit group, which is a set of limits covering certain models or a feature such as batches. Three workspaces with two groups each therefore take six requests, so the script loops over workspace and group pairs.

One platform check comes first: setting workspace rate limits is not available on Claude Platform on AWS. Where the call is available, it needs Admin API credentials, such as a Console Admin API key or an access token with the `org:admin` scope. Keys scoped to a single workspace don't work.